**Does prompt caching help or hurt our Priority Tier input budget on the Claude API? Two teammates disagree.**

Each is half right: writes burn more capacity than ordinary input, and reads burn far less. Per token, Priority Tier input capacity is counted this way:

* Ordinary input: 1 token
* Cache write with a 5-minute TTL (time to live): 1.25 tokens
* Cache write with a 1-hour TTL: 2.00 tokens
* Cache read: 0.1 tokens

Take a 4,000-token system prompt. Sent as ordinary input, it counts as 4,000. Writing it to the cache counts as 5,000 with the 5-minute TTL or 8,000 with the 1-hour TTL. Each later read counts as 400.

These rates concern organizations with an existing Priority Tier commitment. Service tiers are legacy, and commitments are no longer sold.